The Internal use only terms, the Commercial Terms of Service, and the Service Specific Terms are examples of agreements between an organization and Anthropic. An agreement of this kind is what makes Enterprise Frontier Safeguards, abbreviated EFS, available to that organization. Anyone who manages their own bucket for use with EFS is working with a product that is in beta.